**Parse errors on `content[0].text` in an MCP app widget**

`content[0].text` is where an MCP app widget (an interactive UI shown inline in chat) can hit a JSON parse error. The symptom table in the payload-budgeting reference of the `build-mcp-app` skill, from Anthropic's mcp-server-dev plugin, lists this case first. Its likely cause is a tool result larger than the host application's cap on tool-result text. The host swapped in a file-pointer string, so the widget is trying to parse something other than the JSON the server produced.